`design_systems_migration_started` is a Compliance API activity recording that a member started a migration run that publishes Claude Design projects as claude.ai artifacts. Its `design_systems_migration_id` identifies the run, and each `design_project_artifact_published` activity the migration causes carries the same value, so the events from `GET /v1/compliance/activities` can be matched up. An excerpt with other fields omitted:

```json
{
  "type": "design_systems_migration_started",
  "design_systems_migration_id": "dsmg_01HX..."
}
```